`api:"required"` without `omitzero` is the tag combination on required primitives (`int64` and `string`, for example) and required `time.Time` fields in Anthropic Go SDK requests, and those fields are sent even when they hold their zero value. Other required fields behave differently. A map, a slice, a string enum such as `Model`, or any struct besides `time.Time` is tagged `omitzero`, so the SDK drops it from the body or query when it is zero, required or not.